**I understand the permissions for clicking around, but Claude in Chrome also lists alarms, offscreen, nativeMessaging and more. What are those for?**

Claude in Chrome requires these as well:

- `sidePanel` shows Claude beside the page you're browsing.
- `storage` keeps your preferences after you close and reopen the browser.
- `alarms` runs scheduled tasks at times you choose.
- `notifications` alerts you when a task finishes or needs your action.
- `offscreen` plays notification sounds in the background.
- `downloads` lets Claude download files from websites and open them when you ask.
- `declarativeNetRequestWithHostAccess` identifies the extension to Anthropic's servers, which helps Anthropic understand usage and troubleshoot issues.
- `nativeMessaging` will let the extension integrate with Anthropic products on your computer, like Claude Desktop or Claude Code, once Anthropic enables that capability.